# Decision Guide: Which Builder Call Does a Zoom Chat Message Need?

This guide follows the C++ chat example for the Windows Meeting SDK in the partner-built Zoom plugin, published in Anthropic's knowledge-work-plugins repository. In each snippet, `builder` is the `IChatMsgInfoBuilder` on which a message is configured before `Build()` is called.

**Is the message for one person?** Pass that participant's user ID, an `unsigned int`, as the receiver and mark the message as individual.

```cpp
builder->SetReceiver(userId);
builder->SetMessageType(SDKChatMessageType_To_Individual);
```

**Does it answer an existing thread?** Add the thread's ID. The example combines this call with `SetReceiver(0)` and `SetMessageType(SDKChatMessageType_To_All)`.

```cpp
builder->SetThreadId(threadId);
```

**Should some words be bold or italic?** Give a start and an end position once `SetContent` has been called. According to the example's comments, positions are 0-indexed, and the end value is one past the final styled position: the first call below covers 14-17 and the second covers 32-37.

```cpp
builder->SetBold(14, 18);
builder->SetItalic(32, 38);
```

**Should some words be a hyperlink?** Fill in the `insertLinkUrl` field of an `InsertLinkAttrs` struct with a wide-string URL, then apply it to the range of link text, here positions 10-21.

```cpp
InsertLinkAttrs linkAttrs;
linkAttrs.insertLinkUrl = L"https://zoom.us";
builder->SetInsertLink(linkAttrs, 10, 22);
```

**Does the app need to know whether it was sent?** Keep the `SDKError` returned by `SendChatMsgTo` on the `IMeetingChatController`. The example takes `SDKERR_SUCCESS` to mean the message went out, and its private-message function prints "Private message sent" in that case. Its formatted, link and thread functions discard the return value.